**We want a fully hands-off pipeline: Claude downloads a CSV report in the browser, and our code opens it and adds it to the chat. Any objection?**

Yes: that step should have a person in it. For sessions driven by the browser toolset in the Python or TypeScript SDK (beta), a downloaded file shouldn't be read into the conversation until someone decides that it should be. The same rule covers running the file, such as an installer or a script that a page served.

Let the file stay in the download directory until that decision is made. Create that directory with mode `0700`, mount it `noexec,nosuid,nodev`, and keep it away from other tools Claude can call, like a shell or a file tool.